**Sorting any token into its usage field**

Take one token from a Claude API request that uses prompt caching and find its position. If it comes after the last cache breakpoint (the marker ending the cacheable portion), it is not eligible for cache and lands in `input_tokens`. If it comes before the breakpoint, the state of the cache decides. Content being stored by this very request counts as a write, under `cache_creation_input_tokens`. Content stored earlier and reused now counts as a read, under `cache_read_input_tokens`.